The `/claude-api` command, given the argument `api-version`, is the easiest way to upgrade code that calls the Claude API from API version `2023-06-01` to API version `2026-10-21`:

```text
/claude-api api-version
```

The upgrade itself has three steps in order: switch to the new version, update the code for the breaking changes and for the new SDK or CLI version, and test against `2026-10-21` before releasing. On Amazon Bedrock, `2026-10-21` is available only for Claude 4.7 and later models.